Users of Claude Desktop on third-party (3P) can leave comments on their designs and decks and can route one to Claude. The first destination is the chat or task beside which the item was most recently open, and the fallback is the chat or task that created it. With both unavailable, sending from the item's own page begins a new task, except when the Claude tab is off. From version 20.3155.0, a Code session receives comments sent while the item is open beside it. To send a comment, users choose **Send to Claude** or write `@claude`.